**Q: About to register our apps so they can reach Claude with App Attest. What does the form ask for, and is any choice hard to undo?**

As an organization admin, open the Claude Console's App integrations page (`platform.claude.com/keys/app-integrations`) and click **Create app integration**. You supply a name, the workspace to bill (from the **Workspace** dropdown), your Apple Developer Team ID, and between one and 32 bundle IDs. Click **Create app integration** again to finish.

The workspace is the choice to get right. An app integration belongs to a single workspace, and you can't change it afterward. Confirm as well that the workspace doesn't have Anthropic Human Review turned off, because App Attest doesn't work in such a workspace.